Claude Sonnet 4.6 belongs to an earlier generation of Anthropic's Sonnet models. On the Claude API it works with a context window of 1M tokens and can produce up to 128K output tokens in a response. The model supports adaptive thinking, and adaptive thinking is the mode recommended for it. The Sonnet line has since moved on, and the current Sonnet is Claude Sonnet 5.6.